Getting responses guaranteed to conform to a schema stopped requiring a beta header on the Claude API on January 29, 2026, for three models: Claude Haiku 4.5, Claude Sonnet 4.5 and Claude Opus 4.5. Broader schema support and better grammar compilation latency came with the change. Amazon Bedrock and Microsoft Foundry were not part of it, and at that time both kept beta status for the feature, structured outputs.